**Claude Code in VS Code: additions from 2.1.10 to 2.1.19**

Claude Code's VS Code integration received several additions across four releases. Version 2.1.10 showed install counts in plugin listings and added a trust warning when installing plugins. Version 2.1.14 added `/usage`, which displays current plan usage. In 2.1.16 came native plugin management, plus the ability for OAuth users to browse and resume remote Claude sessions from the Sessions dialog. Version 2.1.19 enabled session forking and rewind for all users.